`mcpClient.connect(transport)` opens the Model Context Protocol (MCP) connection that the Anthropic TypeScript SDK's beta MCP helpers rely on. Both objects come from the `@modelcontextprotocol/sdk` package. The transport is a `StdioClientTransport`, built with the server's `command` and `args`, and the client is a `Client`, built with a `name` and a `version`. Await the call before fetching prompts, tools or resources.

```typescript
import { Client } from "@modelcontextprotocol/sdk/client/index.js";
import { StdioClientTransport } from "@modelcontextprotocol/sdk/client/stdio.js";

const transport = new StdioClientTransport({ command: "mcp-server", args: [] });
const mcpClient = new Client({ name: "my-client", version: "1.0.0" });
await mcpClient.connect(transport);
```